**Q: What should install instructions for my service's skill cover?**

Anthropic's "The Complete Guide to Building Skills for Claude" offers a four-step template: download, install, enable and test.

```
## Installing the [Your Service] skill
1. Download the skill:
- Clone repo: `git clone https://github.com/yourcompany/skills`
- Or download ZIP from Releases
2. Install in Claude:
- Open Claude.ai > Settings > skills
- Click "Upload skill"
- Select the skill folder (zipped)
3. Enable the skill:
- Toggle on the [Your Service] skill
- Ensure your MCP server is connected
4. Test:
- Ask Claude: "Set up a new project in [Your Service]"
```

Step 3 has two parts: users toggle the skill on and also confirm that your MCP server is connected. The last step has them ask Claude to perform a task with the service.